**Echoing an agent's words to the terminal from a Ruby session stream**

Picture a command-line tool that asks a Claude Managed Agents (beta) session to summarize a README and should display the answer. Among all the events streaming back, the tool wants those with the agent's text, which comes split into content blocks. A single line prints them: `event.content.each { |block| print block.text }`. That line belongs in the branch for the Symbol `:"agent.message"`.

```ruby
stream = client.beta.sessions.events.stream_events(session.id)
# send the user.message here, after the stream is open

stream.each do |event|
  next unless event.type == :"agent.message"
  event.content.each { |block| print block.text }
end
```